The maker of a board-game rules helper needs to manage his Claude organization from the terminal, but the admin sign-in stops with this message: `This organization doesn't allow signing in without an API key`.

The `ant` CLI on Claude Platform has a fallback for that failure. He reruns the sign-in commands with `--scope "org:admin"` in place of `--admin`:

```bash
unset ANTHROPIC_API_KEY
ant auth login --profile admin --scope "org:admin"
export ANTHROPIC_AUTH_TOKEN=$(ant auth print-credentials \
  --profile admin --access-token)
```

`org:admin` is the OAuth scope required by the Admin API's Workload Identity Federation endpoints. The token he gets this way has one limit: it can manage the organization but can't call Claude, so testing his rules-helper prompts with it won't work.